A team building on Claude Models on Google Cloud (Anthropic managed) or Claude Platform on AWS may wonder whether it can use the same agent feature as teams on the Claude API or Amazon Bedrock. It can, in beta on each of those four platforms. The feature is Claude Managed Agents, and the value of its beta header is:

```
managed-agents-2026-04-01
```